Two builds of a spreadsheet-repair assistant sit side by side in a test suite, one on Claude Sonnet 4.6 and one on Claude Sonnet 5. Given the same broken formula, the newer build opens more sheets through its tools, applies a fix, and then goes back to check the result. The team wonders whether their configuration changed.

Nothing needs to have changed on their side, because the models differ in default behavior. Claude Sonnet 5 is more agentic out of the box than Claude Sonnet 4.6: it turns to tools sooner and is readier to run self-verification loops, meaning rounds of checking its own work. Extra tool calls and rechecks in the logs fit that default. One condition matters: when thinking is disabled, Claude Sonnet 5 becomes less likely to call tools or consider a search.